One of five fixture designs is cheap and light but breaks a hard requirement in the requirements document. A tooling engineer's instinct is to give it a poor score on that line and leave it in the ranking.

The trade-study-report skill in the Claude for Manufacturing plugin handles this differently. In Step 5 it checks constraint compliance separately from scoring, and an option that violates a hard requirement is "disqualified, not low-scoring." According to the skill these are different things, and mixing them is a common error. Claude keeps them apart throughout the study. The disqualified fixture never appears in the ranked comparison. It appears only in its own list, with the violated requirement named, while the four compliant designs are ranked by weighted total.